# Troubleshooting: Updating a Telemetry Destination in the Claude API

These entries cover the beta Update a Telemetry Destination endpoint (`POST /v1/organizations/telemetry_destinations/{destination_id}`), which edits an organization's OpenTelemetry export target.

**The response is a 409 `conflict_error`.**
Another request changed the destination while this update was running. Read the destination again, then retry the update.

**Changing one short header runs into the size limit.**
The header set that results from an update has to stay within the same limits as on create, including a limit of 16,384 bytes. When a request sets a header value, every stored value that the request doesn't set is counted as 4,096 bytes, because the caller can't read its real length. Four untouched headers therefore count as 4 × 4,096 = 16,384 bytes before the new value is added. For a destination with four or more other headers, send the values of those other headers again in the same request.

**The destination is moving to another host and has its own traces URL.**
When `traces.endpoint_url` is set on the destination, an update that gives `endpoint_url` a different hostname or port can't leave it alone. Add `traces.endpoint_url` to the request with a URL on the new hostname and port, or send it as `null`.

**A workspace scope change is refused.**
The `workspaces` parameter carries the new scope in the form used on create. As long as the destination's list contains more than 750 workspaces, the API refuses any update that changes the scope's type or that sends `workspace_ids`.